When a task board appeared in her Claude conversation, Lucía, a volunteer coordinator at a food bank, assumed it was a snapshot. She kept typing requests such as "show only this week's items" and never touched the board itself.

The board comes from an interactive connector, a Claude connector that renders a live app inside the chat, and she can work with its elements directly. Inside an interactive connector, users can filter, sort or drill into data, toggle settings, check boxes and make selections. They can also confirm and execute actions such as mark complete, send or save, and expand or collapse content sections. Lucía can filter the list, expand a section and mark a delivery complete without writing a message. The connector's developer chooses which views and actions to support, so the controls she finds vary from one connector to another.